**`items.paused_reason.error.error`: the error types**

`items.paused_reason.error.error` holds the failed run's error for a paused deployment in the `anthropic_beta_deployments` data source of the Anthropic Terraform provider, a public beta for managing an Anthropic organization and Claude Managed Agents resources as code. Its nested schema lists 14 read-only error attributes, shown here in alphabetical order:

```
agent_archived_error
environment_archived_error
environment_not_found_error
file_not_found_error
mcp_egress_blocked_error
memory_store_archived_error
organization_disabled_error
self_hosted_resources_unsupported_error
session_resource_not_found_error
skill_not_found_error
unknown_error
vault_archived_error
vault_not_found_error
workspace_archived_error
```